Treating setup traffic as a one-time event is a planning error for MCP tunnels in Claude Enterprise. Any run with a setup token needs a path out to Anthropic, and a later replacement of the certificate authority (CA) is included among those runs. The component that makes the connection is `setup`, and the access it needs every time is outbound TCP on port 443 to `api.anthropic.com`.